# A digest sorted by someone else's idea of "important"

The general counsel of a retail chain never told her tools what counts as a big deal for her company. Her regulatory digest still arrived sorted into tiers, with an extra note appended.

In the regulatory-legal plugin from Anthropic's claude-for-legal repository, the reg-feed-watcher skill ranks items against a materiality threshold, the user's own definition of what matters. An empty threshold does not halt the check. The skill has Claude fall back to the default materiality tiers and append a note beginning: "This output used the default materiality tiers because your configuration doesn't have custom thresholds set."

The note also says how to tune them. She can run `/regulatory-legal:cold-start-interview --redo`, or edit `~/.claude/plugins/config/claude-for-legal/regulatory-legal/CLAUDE.md` directly to set thresholds that reflect her company's priorities.